**Incident walkthrough: every MCP server fails at once, on every turn**

An on-call engineer runs several Claude Managed Agents sessions (beta) on the Claude API. Each agent declares two Model Context Protocol (MCP) servers, `github` and `tickets`. One afternoon the sessions that were already running begin to emit `session.error` events of type `mcp_connection_failed_error`, one for each server, at the start of every turn.

**First reading.** That error type means the server could not be reached because of a network error, a timeout or an HTTP failure unrelated to authentication. It has one other meaning: the organization turned off the MCP connector.

**The clue.** Two unrelated servers are failing together, and the pair of errors repeats as each turn begins. This matches the behavior of the connector switch. When an organization admin turns the connector off in the Claude Console, existing sessions continue without their MCP tools and report `mcp_connection_failed_error` for each server at the start of each turn.

**Corroboration.** Three other operations fail while the connector is off: creating a session whose agent has MCP servers, updating a session to add an MCP server, and validating an MCP OAuth credential in a vault (a stored collection of credentials). The engineer tries to create a new session for the same agent, the call fails, and an admin confirms that the setting was changed. On Amazon Bedrock this explanation would not apply, because the Console setting is not available there.

**Response.** After an MCP error, the application can block further interaction, trigger a credential rotation, or let the session continue without the affected server's tools. The credentials are not the cause here, so the engineer blocks the sessions that depend on `tickets` and leaves the others running. The MCP connection is retried on the next transition from `session.status_idle` to `session.status_running`.